**Calling Claude from a Cloudflare Worker or the Vercel Edge Runtime**

Someone deploying TypeScript or JavaScript code as a Cloudflare Worker, or on the Vercel Edge Runtime, may wonder whether an Anthropic library for the Claude API works there. Both environments are supported runtimes, so the code does not have to move to a Node.js server first. The library to install is `@anthropic-ai/sdk`, the Anthropic SDK for TypeScript.